An in-house legal team that wants to move faster on contract review, NDA triage (the sorting of incoming non-disclosure agreements) and compliance workflows can find a plugin for that work in the Claude marketplace. The same plugin also covers drafting legal briefs, organizing precedent research and managing institutional knowledge. It is named Legal, and its page is claude.com/marketplace/plugins/legal.